**Removing a workspace changed nothing**

A smart-thermostat maker wanted its release job to lose access to the `experiments` workspace. The developer destroyed the Terraform resource that had added that workspace, yet the job's federation rule remained enabled there.

In the Anthropic Terraform provider, an `anthropic_federation_rule` is enabled in one workspace by its own `workspace_id`. Each `anthropic_federation_rule_workspace` resource enables it in one more. The rule's `workspace_ids` list holds those workspaces.

The catch is `applies_to_all_workspaces`. While it is `true`, the rule is enabled in every workspace no matter what `workspace_ids` contains. Creating or destroying an `anthropic_federation_rule_workspace` then edits the list and nothing else, which explains the symptom.

For the list to decide where the rule is enabled, set `applies_to_all_workspaces` to `false` and set the rule's own `workspace_id` in the same apply.